**Q: I'm brand new to Claude Managed Agents. What are the moving parts, and what order do I do things in?**

Four concepts make up Claude Managed Agents (currently in beta). The agent is the model with its system prompt, tools, MCP servers, and skills. The environment configures where the work runs. A session is an agent instance running in an environment on a specific task. Events are the messages that pass between your application and the agent.

The basic workflow follows the same order:

1. Create an agent.
2. Set up an environment.
3. Start a session.
4. Stream the agent's responses.